After narrowing the set of reviewed agents, an administrator of self-hosted Claude Managed Agents can see what the next finished check cost. The number on display is always for the check that completed most recently, whether that was the first check over 28 days of sessions or a later daily one. Administrators find it on the **Risk detection** page.